You will find only one catalog entry per Claude model in the new Microsoft Foundry portal, even for a model that can be hosted either on Azure or on Anthropic. For such a model, accepting **Default settings** at deploy time results in a Hosted on Azure deployment without further input. To configure the deployment yourself, open the catalog through **Discover** > **Models**, select the model card, and choose **Deploy** followed by **Custom settings**.